Report Assembly, which is Task 5 of the initiating-coverage skill in Anthropic's financial-services repository, lists four required inputs. Task 1 supplies a company research document of 6,000-8,000 words. Task 2 supplies a financial model with all 6 tabs. From Task 3 comes a valuation analysis with a price target and recommendation, and from Task 4 a charts zip file holding 25-35 charts. All four must be verified before Task 5 starts.